Saying nothing about request parts when you create an environment-variable vault credential through the Claude Managed Agents API gives the secret its widest reach: substitution is enabled in both headers and bodies. Naming just one part narrows it, because the part left unnamed becomes `false`. A developer who wants headers only therefore needs a single key, with no explicit `"body": false`. The field is `injection_location`, inside `auth`:

```json
{"injection_location": {"header": true}}
```